**Q: What can these Claude-powered artifacts actually do?**

Anthropic's July 25, 2025 announcement lists three capabilities for Claude-powered artifacts, the AI apps built and hosted in the Claude app. First, you can use a Claude API within your artifacts, which is what makes them AI-powered. Second, you can process files and create rich UIs (user interfaces) with React. Third, you can see, fork, and customize any artifact, so an existing one can serve as the starting point for your own version. Anthropic released the capability in beta.